**Q: I keep seeing the "playground" plugin mentioned for Claude Code. What does it actually make?**

The playground plugin, in the GitHub repository anthropics/claude-plugins-official, creates interactive HTML playgrounds. A playground is a self-contained, single-file explorer with three parts: interactive controls on one side, a live preview on the other, and a prompt output with a copy button at the bottom. You adjust the controls, explore the result visually, and then copy the generated prompt back into Claude. The plugin's README recommends it when a user asks for an interactive playground, explorer or visual tool, especially when the input space is large, visual or structural and hard to express as plain text. Adding the plugin to your Claude Code configuration enables the playground skill.